To make fewer invocation mistakes in an Electron app built on the Zoom Meeting SDK, use typed wrapper methods for each module. For diagnostics, log the SDK's return codes in a consistent way. Event callbacks, which carry results and error codes from the wrapper's async actions, are best routed through a single internal event bus. All three practices are advice from the partner-built Zoom plugin, given as implementation guidance in its Meeting SDK Electron architecture guide.